A front-end developer worries that applicants who are halfway through a loan form will lose what they typed if the page reloads while they are getting help. The Form Completion Assistant use case in the Zoom plugin for Claude handles this with a practice called progress preservation. It saves the form's state in the browser's `localStorage` before assistance begins and restores it on page reload.

```javascript
function saveFormState() {
  const formData = new FormData(document.getElementById("loan-application"));
  localStorage.setItem("form_draft", JSON.stringify(Object.fromEntries(formData)));
}

function restoreFormState() {
  const saved = localStorage.getItem("form_draft");
  if (saved) {
    const data = JSON.parse(saved);
    Object.entries(data).forEach(([name, value]) => {
      const field = document.querySelector(`[name="${name}"]`);
      if (field) field.value = value;
    });
  }
}
```

The first function turns the form's `FormData` into JSON and stores it under the key `form_draft`. The second parses that draft, finds each field by its `name` attribute, and sets any field it finds back to the saved value.